An engineer is moving a warehouse inventory-reconciliation agent from the Messages API to Managed Agents. The agent works through long sessions, and in the old version she had switched on automatic summarizing of older history. Now she is hunting for the equivalent switch and cannot find one.

There is nothing to switch on. Compaction, the summarizing of older context so long work can continue, is always on in Managed Agents. It compacts the session's conversation history to fit the context window, with no opt-in from the developer.

Usage differs by product, which explains her confusion. In the Messages API, threshold compaction is a beta feature that a request enables with a `compact_20260112` edit, and it starts at 150,000 input tokens by default. Her Managed Agents sessions get compaction without any such edit.